A plant that quotes a delivery date it cannot hit loses the customer twice, once when the job arrives late and once more when the customer recalls the miss at the next request for quote (RFQ). Since customers frequently care most about the date, a correct price does not rescue a quote whose date is wrong. This is the argument made in `date-and-load.md`, a reference file of the `quote-build` skill in Anthropic's Claude for Manufacturing plugin.